Platform availability for client-side fallback spans seven options, each at beta status. The feature is SDK middleware that retries a refused Claude request on models the developer lists, and it is offered on:

- Claude API
- Claude Platform on AWS
- Amazon Bedrock
- Amazon Bedrock (bedrock-runtime)
- Microsoft Foundry
- Claude Models on Google Cloud (Anthropic managed)
- Claude Models on Google Cloud (Google managed)